**Moving a tuned channel into Terraform intact**

A channel whose Claude Tag settings were refined over time can join Terraform with those settings kept. Find Claude Tag's ID for it, which begins with `slch_`, and hold off on writing a resource block. Add this:

```hcl
import {
  to = anthropic_beta_claude_tag_slack_channel.design
  id = "slch_011CZkZmRt4vNq8sHbYw2KdX"
}
```

Workspaces follow the same pattern with an `anthropic_beta_claude_tag_slack_workspace` address and the `slws_` ID that List Slack Workspaces returns. This is Terraform's `import` block, used with the Claude Tag API beta for Claude Enterprise organizations.